Eighteen months and 90 days are the two lookback limits that the Claude for Financial Advisors plugin records for a Schwab read. A request covered by either limit is refused if its end date falls after the current moment in Eastern Time, so Claude is instructed to omit that date and let it default to now. Both sets of dates are in Eastern Time. The 18-month maximum belongs to Schwab's alerts, and the 90-day maximum belongs to Schwab's service-request status feed.